**Am I right that matching a transaction to an invoice and pushing it to QuickBooks are two different mutations in the TRES skill?**

Yes. The `tres-invoice-bill-matching` skill in the TRES Finance plugin for Claude Code links a sub-transaction to an invoice or bill with `matchApAr`, and it sends transactions to the connected ERP with `syncSpecificTransactions`:

```graphql
mutation Match($entityType: String!, $matches: [SubTxMatchInput]!) {
  matchApAr(entityType: $entityType, matches: $matches) {
    results { subTxId entityId depositAccountId }
  }
}
mutation Sync($txIds: [String]!, $entityType: String!) {
  syncSpecificTransactions(transactionIds: $txIds, entitySourceType: $entityType) { status }
}
```

`entityType` must be lowercase, `"invoice"` or `"bill"`, and `entitySourceType` mirrors it. The match runs after the user approves the change summary. The sync needs its own explicit yes every time, even if the opening request asked for it, because it is visible in the ERP and harder to undo than the match.